Counsel for a fitness startup fears that a demand letter could backfire, with the recipient racing to a court it prefers. She also suspects the two companies share a backer. The counterparty diligence in the cease-desist skill of Anthropic's claude-for-legal ip-legal plugin addresses both concerns before drafting.

DJ-plaintiff risk asks whether the counterparty is likely to welcome a cease-and-desist letter as an invitation to file a declaratory-judgment (DJ) action in a forum of its choosing. The skill weighs size, IP portfolio, litigation history, counsel and forum, and rates the risk high, medium or low with a one-sentence reason.

Relationship risk asks whether the sender is the counterparty's customer, whether they share investors, and whether the counterparty is a potential acquirer or partner. The "Not a customer" confirmation comes from the practice profile, and anything else is flagged.